**Q: I set up a cloud task with `/schedule` and got a warning about connectors I never mentioned. What's that about?**

The warning means the new task was given connectors that weren't part of your request. Claude Code 2.1.317 (November 3, 2026) added this warning to the `/schedule` command: it appears when a new cloud scheduled task gets connectors you did not ask for. The message also explains how to remove them, so follow the steps it gives if you don't want the task to have those connectors. The warning was added for newly created cloud scheduled tasks, and it requires version 2.1.317 or later of Claude Code.